**Two engineers compare how they obtained their EFS user profiles**

Priya and Tomás work at different companies. Both run applications on Claude Platform, hold their own key and bucket, and qualify to use one user profile for the whole application under Enterprise Frontier Safeguards (EFS). Neither application had an approved profile at the start.

**Priya:** I created the workspace in the Claude Console with EFS on, and it asked about our end users. I answered No with EFS selected.

**Tomás:** Did you then create the profile yourself?

**Priya:** No. That answer creates or selects the profile, and it's marked as non-promptable. I opened the **User profiles** page, copied the ID, and waited for Anthropic's approval.

**Tomás:** I turned on EFS with the Admin API, so my route was different. I created an `application` user profile and requested EFS approval for it.

**Priya:** What if you had used the Console and seen no question?

**Tomás:** The route would be the same as mine. The Console might ask when you create the workspace with EFS on or turn on EFS for it, but it might not, and the next step depends on which happened.

**Priya:** Where did your request go? I followed up on mine through our Anthropic account team.

**Tomás:** Requests go to the account team as well. We didn't have one, so I contacted the Anthropic sales team at https://claude.com/contact-sales.

**Priya:** And a team that already had a profile approved for the whole application?

**Tomás:** It keeps using that profile, even if setup creates another.